**Capping an External Storage listing**

By default, a listing of External Storage through the Anthropic Terraform provider fetches every item. A value of 0 behaves the same way as no value: it means all items, not none. To put an upper bound on the count, give a number to `max_items`, the optional argument of the `anthropic_beta_external_storages` data source that controls how many items are fetched.

```hcl
data "anthropic_beta_external_storages" "everything" {
  max_items = 0
}
```